Lena, a developer at a travel startup, is writing a parser for a Claude API reply. Her first attempt treats the body as a bare list of webhook endpoints and fails on the opening brace.

The beta call `GET /v1/organizations/webhooks`, which requires the header `anthropic-beta: webhooks-2026-10-07`, returns an object with four top-level fields:

- `data`: an array of `BetaOrganizationWebhookEndpoint` objects, the organization webhook endpoints on the current page.
- `has_more`: a boolean that says whether more endpoints follow this page in list order.
- `first_id`: the ID of the first item in `data`.
- `last_id`: the ID of the last item in `data`, usable as `after_id` to fetch the next page.

Lena's loop should iterate over `data`. Her types should also allow for `first_id` and `last_id` being optional, with a value that is either a string or null.